Checking whether a failed Plugins API upload was stored on Claude Platform does not always give a clear answer. You may find a plugin or version that could be from your attempt without being able to confirm it. The default for such uncertain cases is to regard the object as not yours. One specific trigger for this default is a version whose `release_notes` field, the value you would compare with what you uploaded, is `null`.